Two engineers at a solar installation company plan to run a quoting agent on servers that they operate. One of them can't reach the self-hosted material in the Claude Console, and he wonders whether a colleague in another division already arranged something.

Self-hosted Claude Managed Agents is the product that fits, and it requires access. What the engineer does depends on whether his company has it:

- **No access yet:** contact the Anthropic account team and request access to self-hosted Claude Managed Agents.
- **He belongs to a Claude Console organization that already has access:** sign in to the Claude Console at https://platform.claude.com and switch to that organization, then reload the documentation page that showed the access notice.

If the colleague's organization has access and the engineer is a member of it, switching organizations is the step to take.